Five tools make up what Claude can call when it answers questions about a venture fund's bills, approvals and allocations in the Ceviche finance operations platform. Their names are `aggregate`, `describe`, `fetch`, `search` and `whoami`, and none of them lets Claude create, change, approve or pay anything. Together they form the tool list of Ceviche MCP, the plugin in the Claude marketplace.